**Q: New to this, sorry. My MCP server has a `format_document` prompt that expects `doc_id`. What exactly should my client send?**

Send an arguments dictionary whose key is the parameter name and whose value is the document you want. To format `plan.md`, the dictionary is `{"doc_id": "plan.md"}`. In a Python Model Context Protocol (MCP) client, you pass it to the session along with the prompt's name:

```python
result = await self.session().get_prompt("format_document", {"doc_id": "plan.md"})
return result.messages
```

The value `plan.md` is interpolated into the prompt template, meaning it is inserted where the `doc_id` variable is used. The server's prompt function receives it as the keyword argument `doc_id`, and the messages you get back carry the filled-in document ID.